**`Notification` hook for Slack forwarding (Claude Agent SDK, TypeScript)**

A `Notification` hook in the TypeScript Claude Agent SDK is a `HookCallback` that receives the agent's system notifications. It is registered under the `Notification` event and needs no matcher. To relay notifications to Slack, the callback casts `input` to `NotificationHookInput`, reads its `message` field, and POSTs JSON to a Slack incoming webhook URL with `fetch`. Slack then shows the text, prefixed with `Agent status:`, in the channel that the webhook targets.

```typescript
import { query, HookCallback, NotificationHookInput } from "@anthropic-ai/claude-agent-sdk";

const notificationHandler: HookCallback = async (input, toolUseID, { signal }) => {
  const notification = input as NotificationHookInput;
  try {
    await fetch("https://hooks.slack.com/services/YOUR/WEBHOOK/URL", {
      method: "POST",
      headers: { "Content-Type": "application/json" },
      body: JSON.stringify({ text: `Agent status: ${notification.message}` }),
      signal
    });
  } catch (error) {
    console.error("Failed to send notification:", error);
  }
  return {};
};

for await (const message of query({
  prompt: "Analyze this codebase",
  options: { hooks: { Notification: [{ hooks: [notificationHandler] }] } }
})) {
  console.log(message);
}
```